# Connecting through a trusted provider with a non-matching issuer

When an authorization server that you trust deliberately publishes an `issuer` unequal to its metadata URL, the MCP Inspector's OAuth discovery fails until you loosen that one check yourself. Loosening it affects the discovery step alone, so the `iss` value on the authorization response is still verified as RFC 9207 describes. You make the choice separately for each MCP server, and nothing switches it on automatically. Open Server Settings → OAuth Settings and check **Skip issuer metadata validation**, or use the catalog file key `oauth.skipIssuerMetadataValidation`. It has no effect on a server that has `oauth.expectedIssuer` set.